**Same old sandbox API, two different upgrade holds**

Consider two clusters that run self-hosted Claude Managed Agents on Google Kubernetes Engine (GKE), one on 1.35 and one on an early 1.36 patch that precedes 1.36.3-gke.1767000. Both get the Agent Sandbox `v1alpha1` API from GKE, and both must pause automatic upgrades before moving their sandboxes to `v1beta1`. The pause is a maintenance exclusion, and it has to outlast the move. The 1.35 cluster needs `no_minor_upgrades`. The early 1.36 cluster needs `no_upgrades`, and GKE caps how long that one runs, so plan the move inside that limit.